Fast mode in Zoom Scribe is what the `scribe` skill of the partner-built Zoom plugin for Claude recommends when a user uploads one file and expects a transcript immediately. The flow has four steps. The browser uploads the file to the developer's backend. The backend generates a token called a Build JWT. It then calls the transcription endpoint:

```
POST /aiservices/scribe/transcribe
```

Finally, the backend returns the transcript JSON to the caller.